An IT administrator, Derek, maintains the machine that runs his team's Claude Agent SDK automation. An MCP (Model Context Protocol) server that requires authorization now shows as `failed`, and his first idea is to blame the server's vendor.

The error text is worth reading first. Each server has an `McpServerStatus` entry in the SDK, and a `failed` entry can carry an `error`. When a server returns an authorization challenge, Claude Code has no token to send, and that `error` starts with `Couldn't read the stored credentials` or `A request to MCP server`, Claude Code couldn't read its credential store. This differs from `needs-auth`, which means no usable sign-in was found. The agent run continues without the server's tools. Before Claude Code v2.1.307, a locked Mac login keychain produced `needs-auth` instead of `failed`.